**Opus or Sonnet in Claude Tag?**

*Q: Claude Tag in Slack: Sonnet only, or Opus too?*

The options include both Opus and Sonnet models. Claude Tag (Claude working in Slack, on Team and Enterprise plans) draws those options from the models your organization allows, so a given Opus or Sonnet version is available to you only if your organization permits it.

You can ask for a specific version in a thread:

```text
@Claude switch to Claude Opus 5.5 for the rest of this thread.
```

Naming a family works too. With a request such as "use the latest Opus here", Claude switches to the newest model of that family that your organization offers. The reply acknowledging the switch still shows the previous model in its footer, and the next reply shows the new one.